Someone at a small nonprofit asks a grant-finding assistant to locate funders for a youth orchestra. The screen shows a spinner right away, with no word on what the assistant plans to do, and little text follows for a long stretch. The developer, who built it on Claude Fable 5.2 with the Claude API, has been inserting a canned "Working on it" message.

Two Claude Fable 5.2 behaviors explain the silence. It might make its first tool call (an action such as a funder search) without saying what it's about to do. It also sometimes writes few progress updates during long runs of tool calls. Ask for both things in the prompt: an opening line and regular updates. One possible wording:

```text
Before your first tool call, tell the user in one line what you're about to do.
Then give regular short updates as the search proceeds.
```

See "Keep users informed during long turns" in the Claude Fable 5.2 prompting guide.